Claude on Amazon Bedrock remains available. Anthropic said so in the changelog entry that announced general availability of Claude Platform on AWS, its offering that gives AWS customers the full Claude Platform through AWS. Both services are therefore offered side by side, and on Bedrock AWS is the data processor.